**Limiting which extensions members install in Claude Desktop**

An organization may want to provide its own desktop extension, meaning a local MCP server packed as an MCP Bundle (`.mcpb`), and restrict which ones members add to Claude Desktop. Both are possible for Team and Enterprise organizations. The features involved are the controls for managing desktop extensions, such as uploads, the allowlist, and device keys.